Thinking in kept turns becomes invalid, on Claude models with preserved thinking, when a summarization request is sent with a different system prompt or different tools than the conversation has been using. A developer avoids this by passing the same system prompt and tool definitions to the summarization call as to ordinary turns. Matching them is one of the requirements for on-demand compaction, the Claude API beta feature that uses the `compaction` parameter and the `compact-2026-09-04` header.